**Change request: replace the CA certificate on our MCP tunnel**

*Scope.* One MCP tunnel on Claude Platform (research preview), provisioned with the manual flow. The tunnel carries traffic to MCP servers in our private network through our proxy. The person doing the work needs the organization's admin role, because the developer role can view tunnel details but cannot change them.

*Reason for care.* The CA certificates registered on the tunnel are what Anthropic checks when it verifies inner TLS to the proxy. A tunnel holds at most two active certificates, which lets the old and new ones overlap so that the swap causes no downtime.

*File preparation.* Bring the CA certificate as a `.pem`, `.crt`, or `.cer` file of 8 kB or smaller. The Claude Console rejects private-key material and any content that is not a `BEGIN CERTIFICATE` block.

*Steps.*
1. On the tunnel's detail page, scroll to **Certificates** and click **Add certificate**.
2. Supply the certificate by clicking **Choose file**, by dragging the file onto the text area, or by pasting the PEM block.
3. Click **Add certificate**. Check that the new fingerprint and expiry are listed and that the slot count on the section header has incremented.
4. Redeploy the proxy with the new key pair.
5. Confirm that traffic is flowing.
6. Click **Revoke** on the old certificate's row. This step waits until step 5 has passed.

*Expected end state.* The list shows the new certificate and still shows the old one, now marked with a **Revoked** badge.